**Q: My test for the Anthropic C# SDK sets an env var, and another one captures stderr. Anything special I need to do?**

Each kind has its own xunit collection in the anthropic-sdk-csharp repository. A test that mutates environment variables joins this collection, which is defined with parallelization disabled:

```csharp
[Collection("EnvVarMutating")]
```

A test that redirects `Console.Error` shares this one, so that such tests don't interleave with each other:

```csharp
[Collection("console stderr")]
```

Joining the collection is only half of the convention. The repository's CLAUDE.md guide also expects both kinds of test to restore what they change: the environment variables in the first case, and `Console.Error` in the second.